**Lab exercise: write a transcript file from a Claude Managed Agents session in PHP**

*Goal.* Record an overnight Managed Agents run to disk so it can be read in the morning. Assume PHP SDK 1.0.0+, a `$stream` already opened with `streamStream()` on a streaming Guzzle transporter, and a user message sent after that.

*Requirements.* Log the agent's text, tool names and errors. Resolve paused tool calls. Release the stream at the end.

*Solution.*

```php
use Anthropic\Beta\Sessions\Events\ManagedAgentsUserToolConfirmationEventParams;

function approve($event): bool
{
    return false; // nobody is watching this run
}

$log = fopen('transcript.txt', 'a');

foreach ($stream as $event) {
    match ($event->type) {
        'agent.message' => array_walk(
            $event->content,
            static fn($block) => $block->type === 'text' ? fwrite($log, $block->text) : null,
        ),
        'agent.tool_use' => fwrite($log, "\n[tool] {$event->name}\n"),
        'session.error' => fwrite($log, "\n[error] " . ($event->error?->message ?? 'unknown')),
        default => null,
    };
    if (in_array($event->type, ['agent.tool_use', 'agent.mcp_tool_use'], true) && $event->evaluatedPermission === 'ask') {
        $client->beta->sessions->events->send($session->id, events: [
            ManagedAgentsUserToolConfirmationEventParams::with(
                result: approve($event) ? 'allow' : 'deny',
                toolUseID: $event->id,
            ),
        ]);
    }
    if ($event->type === 'session.status_idle' && $event->stopReason->type !== 'requires_action') {
        break;
    }
    if ($event->type === 'session.status_terminated') {
        break;
    }
}
$stream->close();
fclose($log);
```

*Discussion.* The stream object is iterated as it is, and `match` branches on the `$event->type` string. Each branch reads its own property: `content` for messages, where only blocks of type `text` are written, `name` for tool use, and the nullsafe `error?->message` with an `'unknown'` fallback for errors.

`approve()` is the developer's own function. In an attended run it could ask a person or apply a rule, but this job has no observer, so every paused call gets `deny`. Once either `break` fires, `$stream->close()` releases the stream.